A contractor joins a project whose repository tells Claude Code to refuse messages from other sessions. She coordinates two sessions on purpose, so she starts Claude Code with `--settings` allowing them. On her laptop that works. On an older workstation the messages are still dropped.

The likely difference is the Claude Code version. The repository sets `crossSessionInbound`, the key that accepts, holds, or refuses incoming messages such as `SendMessage`, in `.claude/settings.json`. Before v2.1.361, a `hold` or `refuse` in that file could not be overridden by any other source to let more messages through. From v2.1.361, the shared file's value gives way when the key is set by the `--settings` flag, by an untracked `.claude/settings.local.json`, or by managed settings other than the user-writable Windows HKCU registry. She should bring the workstation to v2.1.361 or later.